**`BetaWebFetchTool20260309`**

`BetaWebFetchTool20260309` is a version of the web fetch tool in the Claude beta Messages API. It has a `use_cache` parameter, whose purpose is bypassing cached content. The object is a member of `BetaToolUnion`, the union of tool definitions, where it appears alongside other web fetch versions such as `BetaWebFetchTool20250910` and `BetaWebFetchTool20260209`.